Content blocks are the parts that make up a Claude message, and one streamed Messages API response can contain several of them, with types such as `text`, `tool_use` and `thinking`. The type matters when a stream is interrupted. Tool use blocks and thinking blocks cannot be partially recovered. Streaming can be resumed from the most recent text block, except for streams with structured outputs or strict tools, where the request is sent again and the partial output is discarded.